**Briefing: the Steward's review in What If the Steward Built This**

**Subject.** This briefing covers the review offered by What If the Steward Built This, a Claude marketplace plugin that Lex from SigmaStudioz made. The plugin is listed on claude.com and ships with one skill, `what-if-the-steward-built-this`.

**Trigger.** The review is given on request. The listing says the plugin delivers it when asked to have the Steward take a look, and it describes the result as a "plain-verdict review."

**Contents.** Five items make up the review, in the listing's order:

1. The asset, together with its numbers.
2. What stays protected and who may touch it.
3. The team's own past rule.
4. A runbook that a second person has performed.
5. A fallback for every single point of failure.

A runbook is a written procedure for carrying out a process, and a single point of failure is an element whose loss stops the whole process. Two conditions in the list are specific: the runbook is one that a second person has actually performed, and the fallbacks cover every single point of failure.

**Stated approach.** The listing describes the plugin's method as building on what only the team has, guarding the core, and making the work last beyond any one person, vendor or copy. The item about what stays protected echoes the idea of guarding the core, while the runbook and fallback items echo the aim of outlasting any one person, vendor or copy.